**A mentoring conversation about an MCP tunnel on a Linux host**

A new operator and a senior colleague are reviewing an MCP (Model Context Protocol) tunnel for Claude Enterprise.

**New operator:** We have no Kubernetes cluster. Is this deployment still a normal one?

**Senior colleague:** Yes. Docker Compose on a Linux host is a supported way to deploy the tunnel, and testing a tool call is part of that setup.

**New operator:** I think I typed the wrong domain during setup. Are we stuck with it?

**Senior colleague:** No. When setup has stored a wrong domain or ID, the value can be corrected. There are also setup repairs, which include running setup again and revoking a certificate authority, or CA, that is unused.

**New operator:** Speaking of the CA, is it the only thing with certificate rules?

**Senior colleague:** The certificate requirements have rules for the CA and rules for the server certificate, so read both sets.

**New operator:** An old wiki page of ours mentions `mcp-proxy`, but I see `tunnel-gateway` and `tunnel-client` here. Did we lose something?

**Senior colleague:** That page describes the research preview. Its Helm chart 2 called the proxy image `mcp-proxy` and came without any tunnel client image. The current release names the proxy `tunnel-gateway`, and `tunnel-client` is its second image. What you see is the current pair.

**New operator:** And if we find a leftover research preview tunnel in claude.ai?

**Senior colleague:** It keeps working. If its page shows "This is a beta tunnel", we replace it instead of upgrading it, and until then we check that renewal runs, because its server certificate expires after 90 days.